**I assumed the model behind Claude Code remembers my session, so only my newest message gets sent. Is that right?**

That's a misunderstanding. Claude Code makes a fresh API request for each message you send, and the model retains nothing from one request to the next. It therefore reads the complete context every time, which consists of:

- the system prompt
- your project context
- all earlier messages and tool results
- the message you just wrote

Prompt caching is what keeps this affordable in Claude Code: the API reuses the portion it already processed and fully processes only what is new.